**Q: Any sample MCP Apps that deal with audio, video or documents? I always mix up which one does speech in and which does speech out.**

Several ready-to-run examples in the modelcontextprotocol/ext-apps GitHub repository cover this. MCP Apps are interactive HTML interfaces that a Model Context Protocol server returns for display in the chat. On speech, `say-server` does text-to-speech and `transcript-server` does speech-to-text. The media examples are `pdf-server`, `video-resource-server`, `sheet-music-server` and `say-server`. The utility examples are `qr-server`, `system-monitor-server` and `transcript-server`. All of them are in the repository's `examples` directory.